**I added `/**/*.pem` to `denyRead` so that Claude Code's sandboxed commands can't open any PEM file on my Linux server. That covers the whole disk, right?**

It covers nothing. On Linux and WSL2, a wildcard in `sandbox.filesystem.denyRead` other than a trailing `/**` works only after the first directory name of the entry's full path. Your entry starts with `**` before any directory is named, so it blocks no reads.

Anchor the pattern to a top-level directory, and add a separate entry for each top-level directory you want covered. For `/srv`:

```json
{
  "sandbox": {
    "filesystem": {
      "denyRead": ["/srv/**/*.pem"]
    }
  }
}
```

In that version `srv` is the first directory name and the wildcards follow it.